Six aspects of Claude Tag in a single Slack channel can be managed with Terraform: whether Claude is on, where its sessions run, what it does while a Slack guest is present, what instructions it has, which model it uses and how it takes part in the channel. They correspond to `enabled`, `environment_id`, `guest_policy`, `instructions`, `model` and `reply_mode`. Each one is optional, and all of them sit inside `settings` on the `anthropic_beta_claude_tag_slack_channel` resource of the Anthropic Terraform provider, which is in public beta.